**Why per-chunk timings sit beside the request**

As translated subtitles arrive from Claude, a live-captioning service starts a small OpenTelemetry span, a timed unit of work, for each piece it pushes to viewers. The developer expected those spans to appear indented under the Claude request. Instead they line up next to it.

That layout is how the Anthropic SDK's tracing works for streams. A span started while your code is reading a stream becomes a sibling of the SDK's `anthropic.messages.create` span. It does not become a child of it.

Grouping takes a parent that you create. Start a span of your own before making the call, make the streaming request inside it, run the whole read loop inside it too, and end it afterward. The SDK span and every caption span are then grouped with the request under that one enclosing span.